Giving a team its own Claude API workspace plus a secret-free CI identity takes five Terraform resources. A workspace (`anthropic_workspace`) holds the team's work, an account (`anthropic_service_account`) is the identity, and `anthropic_workspace_service_account` gives it the developer role in the workspace. An `anthropic_federation_issuer` and an `anthropic_federation_rule` then allow GitHub Actions workflows to act as that account without a stored credential. This setup follows `organization/federated-ci`, an example in the `anthropics/terraform-provider-anthropic` repository.